`REVIEW.md` is the review policy for Claude's pull request reviews. The tech lead writes it and places it at the repo root. It is divided into the passes the organization cares about: bugs and logical errors; security and vulnerabilities; and compliance against the spec (`spec.md`), the implementation plan (`plan.md`), and design principles. The file also defines which findings count as Important rather than as a Nit, and it lists what Claude should skip.